Some tickets handled by a payments startup's test-writing agent show a consultation with the senior model, and many show none. The developer wants a steady rhythm of a few check-ins per job.

The agent uses Claude's advisor tool (type `advisor_20260301`, beta header `advisor-tool-2026-03-01`), where an executor model consults a stronger advisor model. Unsteered executors tend to under-call it in some domains, coding in particular.

Anthropic suggests two system prompt blocks for consistent timing and roughly two to three calls per coding task. The timing block says when to call, including before substantive work and on completion. The advice block says how to treat what comes back. The developer prepends both to the executor's system prompt, timing first with advice directly after, ahead of any other sentence mentioning the advisor.

For a Claude Haiku 4.5 executor on mostly coding or write-task workloads, Anthropic offers an alternative block that replaces both.